Turning a question into a command and opening it with a verb like "Generate," "Write," or "Create" changes the structure of a prompt for Claude. The request now tells Claude what to do instead of asking it something. Claude Academy's course "Building with the Claude API" has a name for this structural habit of choosing instructions over questions and leading with action verbs: being direct.